Self-hosted sandboxes in Claude Managed Agents (beta) don't support GitHub repository resources. That limit also rules out repository skill discovery, the session-start scan that finds skills in the root `.claude/skills` directory of a mounted repository, since the scan needs a repository mounted through `github_repository`. Discovery runs in cloud sandboxes, so a session that depends on skills stored in GitHub has to use one.